**Q: I need raw response access in the Anthropic Java SDK but I'm stuck on 0.5.0. Which release added it, and is there anything breaking in that upgrade?**

Raw response access was added in version 0.6.0 of the Anthropic Java SDK, released on 2025-03-05, so it is the very next version after yours. The same release allowed configuring timeouts granularly. There is one breaking change to plan for: 0.6.0 refactored the multipart form-data implementation. Multipart form data is the HTTP request format that splits a body into several parts, so review any code of yours that depends on the SDK's multipart handling. If you go further, 0.8.0 (2025-03-13) was also breaking, since it moved classes into subpackages and shortened names.